A museum's exhibit-planning assistant on Claude Fable 5.1 saves space by condensing Claude's reasoning to two sentences before it archives each turn. When a curator reopens a project, the Claude API answers with a 400 saying the block "cannot be modified."

With preserved thinking, earlier `thinking` blocks are replayed in later requests, and each one has to come back exactly as the API returned it. Summarizing the text counts as modifying it, and so does truncating, re-wrapping or otherwise reformatting it. The error is `thinking_modified`, a separate 400 from an ordinary prefix mismatch. The diff script `prefix_diff.py`, which compares two requests, prints:

```
! the thinking text of the block in messages[i] differs
```

The archive should hold every `thinking` block byte for byte and replay it unchanged. If curators want a short version to read, it goes in a separate field that is never sent to Claude.